**What Claude needs to draw a theory of change**

Claude requires no uploaded files to draw a theory of change, the causal chain from a program's inputs through outcomes to impact, in chat. A sentence or two is enough, provided it covers who the program serves, what it does, and what outcome it aims for. Claude fills in the causal logic between those points. A youth mentoring program, for example, can be described as pairing high schoolers with adult mentors for weekly meetings over a year, with higher graduation rates as the goal.